**Why Claude can't search for images, or asks before it does**

If Claude won't look up images in Claude Desktop on third-party (3P) 20.10192.0 or later even though the feature is turned on, check whether this is a Code session, whether an administrator disabled web search or made it require approval, or whether the user blocked the search server. Any of these makes the feature unavailable. A prompt before an image search has other causes: the user marked the server **Needs approval**, or `mcpPersistentAlwaysAllowEnabled` is `false`. Otherwise, Brave image search proceeds without asking.